`voyage-finance-2` is the Voyage AI by MongoDB text embedding model optimized for finance retrieval and retrieval-augmented generation (RAG). It appears among the previous-generation models. The context length is 32,000 tokens, and the embedding dimension is fixed at 1024, without the 256, 512, or 2048 options that models like `voyage-4` provide. Developers on Claude Platform can consider it as a third-party model, because Anthropic has no embedding model of its own.